On demand is one of the three modes in Claude's Tool access setting. With it selected, connectors (the services connected to Claude) aren't loaded until Claude searches for the right one based on the request. Claude finds the most relevant connectors and loads only those. The trade-off is that Claude may take an extra step to find the right connector before using it. The mode is available for all users on Claude, Cowork, Claude Desktop, and Claude Mobile (iOS and Android).